**`mcp-proxy` refuses to start after I added a key I guessed at. Shouldn't it just ignore fields it doesn't know?**

No. In the Claude Enterprise MCP tunnel stack, `mcp-proxy` doesn't start when its configuration holds an unrecognized key, so remove the one you guessed. The proxy settings are `routes`, `upstream.allowed_ips`, `upstream.tls.ca_file`, `upstream.tls.include_system_cas`, and `log_level`. Only `routes` is required.

Check your nesting too. A dot in those names marks a nested key, so `upstream.tls.ca_file` means `ca_file` inside `tls` inside `upstream`. These fields configure `mcp-proxy` itself. They do not configure a forward proxy, so forward proxy details don't belong among them.